Clicking "Delete organization" in Claude Console does not remove the organization straight away. A modal comes up first, showing the word "Delete" followed by the organization's name, in the form "Delete [your org name]". To get past this step and go on toward confirming the deletion, the Console Admin selects "Acknowledge & continue".